On his phone between meetings, Kwame read a small fix from a fork of his team's design-system repository. He wanted the automated reviewers to run, didn't bother copying the long commit hash, and posted only `@claude approvals rerun`. The contributor had been pushing all morning, so Kwame wondered which commit he had just stood behind.

In Claude Approvals, a maintainer (someone with write access) vouches for a fork's commit so that classifiers such as Code Review can run for it. When the SHA is left out, the command can cover the commit that was latest when the maintainer commented, which might be newer than the one Kwame read.

To name the commit, he reads the latest change and adds its full SHA, making the command the comment's only text:

```
@claude approvals rerun 8b41d0e6c27f935a1e6d4b08f3a92c750d18e6b4
```

Vouching applies outside observe mode, and classifier runs are billed.